**Q: I can test one input against Claude. How do I run the entire dataset and keep everything together?**

Add an orchestrator function. In the Python evaluation pipeline from the Claude Academy course "Claude with Amazon Bedrock", that role belongs to `run_eval`:

```python
def run_eval(dataset):
    results = []
    for test_case in dataset:
        result = run_test_case(test_case)
        results.append(result)
    return results
```

It loops through every test case in the dataset, calls `run_test_case` on each, and collects the results into a single list. `run_test_case` is the function that handles one case: it gets Claude's output, grades it, and returns a dictionary with the keys `output`, `test_case` and `score`. The returned list therefore has one dictionary per test case.